An events company runs Zoom meetings, webinars and a Video SDK app, and its developer, Hana, wants one endpoint that learns when a live data stream begins or ends in any of them.

Zoom RTMS announces streams through webhook events, which the manual WebSocket example in the Zoom plugin for Claude (`anthropics/knowledge-work-plugins`) collects into two lists. The `session.` events belong to Video SDK.

```javascript
const RTMS_EVENTS = ['meeting.rtms_started', 'webinar.rtms_started', 'session.rtms_started'];
const RTMS_STOP_EVENTS = ['meeting.rtms_stopped', 'webinar.rtms_stopped', 'session.rtms_stopped'];

app.post('/webhook', (req, res) => {
  // CRITICAL: Respond 200 IMMEDIATELY before any processing!
  res.status(200).send();
```

The example marks one rule as critical: the handler responds 200 immediately, before any processing. Hana therefore sends the reply first, then checks `event` against the lists and passes `payload.object` to `handleRTMSStarted` or `handleRTMSStopped`.